**Showing students the expert's hint**

A math tutoring product runs on Claude Sonnet 5.6 and lets it consult Claude Opus 5.5 on proofs. The product manager asks for an "expert hint" card that displays what the second model suggested, and a developer starts looking for that text in the API response.

The consultation happens through the advisor tool, a beta feature, with Claude Opus 5.5 as the advisor. When Claude Sonnet 5.6 uses this tool, the advice comes back in an `advisor_redacted_result` block. That block is encrypted, so application code can't read it, and the card can't be filled from it.

The developer should base what students see on Claude Sonnet 5.6's own reply. Teams migrating from Claude Sonnet 5.5, Claude Sonnet 5, Claude Sonnet 4.6, Claude Haiku 5.5 or Claude Haiku 4.5 should check for any code that expects readable advice.